**Filling in a model-by-platform grid for Claude Managed Agents. Which cells are beta and which aren't?**

Every cell gets the same value: beta. Claude Managed Agents, Anthropic's pre-built agent harness that runs in managed infrastructure, has beta status for all models on four platforms:

- Claude API
- Amazon Bedrock
- Claude Platform on AWS
- Claude Models on Google Cloud (Anthropic managed)

So the row for `claude-opus-5-6` and the row for `claude-haiku-4-5-20251001` both read "beta" all the way across. One footnote belongs under your grid: a shared status does not mean identical behavior. On Amazon Bedrock, Claude Platform on AWS, and Claude Models on Google Cloud (Anthropic managed), some features and session behavior differ from the Claude API.